A "claude.ai " prefix on an MCP server name in Claude Code, including the space after "claude.ai", marks that server as a claude.ai connector. Claude Code can't remove these connectors. It says so with the message `Names that start with "claude.ai " are claude.ai connectors, which Claude Code can't remove` or with `claude.ai connector, Claude Code can't remove it`.